**Enforce verdicts** needs about a minute to reach every Anthropic server, whether you turn it on or off, and requests already in flight complete under the old setting. Turning it on gates Claude on your AI security server's verdicts, after a confirmation dialog that restates your failure handling choice. Turning it off stops all Inference hooks checks for the Claude Enterprise organization and keeps the configuration. Set **Mode** to **Shadow mode** beforehand to evaluate verdicts on live traffic without blocking anyone.